**The `InputRequiredResult` pattern and errors in MCP Sampling**

The `InputRequiredResult` pattern determines how errors work in Sampling, the Model Context Protocol (MCP) feature through which a server asks a client to obtain a language model completion. Under this pattern the server is not waiting for a response. As a result, when an error occurs while the client handles a sampling request, the client does not need to replay the initial call with an error message. Sampling is deprecated as of protocol version `2026-07-28`, and new implementations SHOULD NOT adopt it.